**More than 45 million docs, decks, and designs**

More than 45 million docs, decks, and designs had been made in Claude by October 8, 2026, according to Anthropic, counting from when the tools for creating them arrived in every Claude conversation. On that date the company removed the beta label from those tools and opened them to all plans, Free among them. The tools in question are Claude Docs, Slides, and Design.